Four sets of questions can sort out what a person does and doesn't know before prompting Claude. What do I tell the agent I want? What am I aware I haven't worked out? What is too obvious to write down, though I would recognize it if I saw it? What haven't I considered at all, and do I know how good the result can be? In order, these correspond to Known Knowns, Known Unknowns, Unknown Knowns and Unknown Unknowns, the breakdown used by the author of the July 6, 2026 article "A field guide to Claude Fable 5."